A parcel locker app in Java gets back a `StructuredMessage<ContactInfo>` from Claude, and the developer is about to feed the first text block into a JSON parser to recover the recipient's name and email.

No extra parser is needed. With structured outputs in the Claude Java SDK, where a class passed to `outputConfig()` sets the schema of Claude's response, the text block already holds the parsed object. Stream the content, flatten it to text blocks, take the first, and call `.text()`. That final `.text()` returns the typed object.

```java
static class ContactInfo {
    public String name;
    public String email;
}

void main() throws Exception {
    AnthropicClient client = AnthropicOkHttpClient.fromEnv();

    StructuredMessageCreateParams<ContactInfo> params = MessageCreateParams.builder()
        .model(Model.CLAUDE_OPUS_5_6)
        .maxTokens(1024)
        .addUserMessage("Deliver to Lena Novak, lena@example.com.")
        .outputConfig(ContactInfo.class)
        .build();

    StructuredMessage<ContactInfo> response = client.messages().create(params);
    ContactInfo contact = response.content().stream()
        .flatMap(block -> block.text().stream())
        .findFirst().orElseThrow().text();
    IO.println(contact.name);
}
```